**We tested Auto mode in Claude Desktop on 3P, and Microsoft Foundry isn't reviewing actions for a model our team relies on. What should we do if that's still the case at the cutoff?**

Turn off **Allow Auto mode**, the `autoModeEnabled` key. The cutoff is February 16, 2027, when Claude Code's built-in safety check ends. That check reviews actions when the provider doesn't, and without it, an action that needs a review and gets none waits for a user's approval or doesn't run.

Turning the setting off removes Auto mode from both the Claude tab and the Code tab. The removal takes effect once each user quits and reopens Claude Desktop.